**Review comments on a draft plan for creating a Claude design system**

A teammate drafted a plan for creating a Claude design system, the set of colors, typography, components, and layout patterns that Claude applies to new designs and decks. The feature is in beta on Pro, Max, Team, and Enterprise plans, and it stays off on Enterprise until an owner turns it on.

> Draft: "Our product UI is a React component library. We'll describe the components to Claude in a chat."

**Comment:** A more direct route exists. Because the design system already exists as React components, run this in Claude Code:

```
/design-sync
```

The command reads the tokens and components directly, and product design systems in code are what it works best for.

> Draft: "Marketing only has Figma files, logos, and fonts, so they need engineering to turn those into code first."

**Comment:** No code is needed. Marketing can ask Claude in a chat to build a design system from connected apps, uploaded files, Figma files, decks, logos, and fonts. The chat route works best for brand design systems made of fonts, colors, and guidelines.

> Draft: "Standalone Claude Design only takes design files."

**Comment:** Claude Design at claude.ai/design extracts a reusable design system from much more than that. A repository can be linked or uploaded, and Claude reads its components and styles. Prototypes count, including screenshots and web flows as well as existing design files. A well-designed PowerPoint or PDF that reflects the brand can work too, with Claude extracting colors, layout patterns, and typographic choices. Logos, color palette files, and typography specimens can be uploaded as individual assets.